**The `anthropic.advisor` thread**

`anthropic.advisor` is the name under which an advisor consultation shows up in a Claude Managed Agents (beta) event stream. The advisor is the model a coordinator agent consults mid-turn, and the consultation appears as a short-lived thread. Its guidance is delivered as an `agent.thread_message_received` event, the same type that subagent reports use, so the `from_agent_name` value `"anthropic.advisor"` is what sets it apart. This Python SDK loop branches on that value.

```python
with client.beta.sessions.events.stream(
    session.id, betas=["managed-agents-2026-04-01"]
) as stream:
    for ev in stream:
        if ev.type == "agent.thread_message_received":
            if ev.from_agent_name == "anthropic.advisor":
                print("[advice] advisor guidance received")
            else:
                print(f"[report] {ev.from_agent_name} returned")
        elif ev.type == "session.status_idle":
            break
```